**Removing long-idle suspended CMA sandboxes**

A CMA session whose worker has exited but which has not ended keeps a suspended sandbox and its volume in the Kubernetes cluster. An operator who wants these cleared after, say, 30 days of inactivity starts `cma-dispatcher` with `-retention-days 30`. The dispatcher's sweep judges age from the claim's `anthropic.com/last-active` annotation and removes suspended claims past the limit. If that annotation is absent or unparsable, the claim is kept, because the sweep never treats such a claim as old.